Mei, a product manager, uses Cowork and chat in the Claude desktop app. One morning the built-in browser there stops being available to her, and Claude can't use it either. The developer at the next desk still sees his local dev server preview in the Code tab, so she suspects her install is broken.

A likely explanation is her organization's policy. When an administrator deploys the managed setting `disableBrowserExternalNavigation` with the Boolean value `true`, the built-in browser in the desktop app's Cowork and chat is turned off entirely, for people as well as for Claude. The Code tab is treated differently: its Browser pane loses external browsing, but localhost dev server previews keep working, which matches what her colleague sees.

The key belongs to managed settings, the configuration an organization deploys, so Mei should ask her administrator about it. The terminal CLI ignores the key.